Eager for good news, the lead on a SQL-query helper refreshes the results page while the eval is still going and sees the new prompt far ahead. Twenty minutes later the lead has vanished, and her screenshot is already in the team chat.

In the claude-api skill's `/claude-api hillclimb` loop, the report builder should run only after the round's eval runner has exited. While the runner is still appending, the new variant's row shows scores from however many cases have landed so far. The full viewer, `build-report.mjs`, badges that row as a partial `N/M cases` run. The lite builder, `build-report-lite.mjs`, shows only a lower case count, which is easier to overlook. Neither version should be published. Partial reads can show a sign that flips once the batch finishes, so a score that must be reported mid-run is flagged as `N/total`.